**How do I tell which citations came from real research and which Claude supplied from memory?**

Look at the tags. The drafting skills in the Litigation Legal plugin, such as `/brief-section-drafter`, tag every citation with the research source it came from. Anything drawn from model knowledge alone is flagged as `[verify]`. When you draft a legal research memo in Claude Cowork with these skills, the `[verify]` flags tell you what to confirm before anyone relies on the memo. This tagging is a feature of the plugin's drafting skills, and the plugin may not be available yet if your admin manages plugins.